**My app has a read-only mode and an edit mode. Can I just send a different `tools` list when the user switches?**

On the Claude API that costs you the whole prompt cache. The `tools` array is normally fixed for a conversation's lifetime: it sits at the very front of the prompt prefix, so editing it invalidates everything cached. Mid-conversation tool changes, a beta feature, let you add and remove tools between turns while the cached prefix survives. You append a system-role message carrying `tool_addition` or `tool_removal` blocks to `messages[]`. It needs the beta header `inline-tools-2026-09-15` or `mid-conversation-tool-changes-2026-07-01` (the latter is the only one on Bedrock Mantle and Vertex) and a supported model such as Claude Opus 5.6 or Claude Sonnet 5.6. Claude Sonnet 5 is not supported.